Sales analysts upload dashboard screenshots to a Claude-powered tool that returns a cleaned-up chart for slides. The developer's tests record only file paths typed into the transcript text, so anyone judging a case has to hunt through folders for the pictures.

Evals built with `/claude-api build-eval` handle images, screenshots and generated files as sidecar files, saved separately and referenced through a structured `attachments` slot. The report can then display them inline.

Where the reference goes depends on the direction of the artifact:

- **Inputs** attach on the case's row in `results.jsonl`. The uploaded dashboard screenshot goes here.
- **Outputs** attach on the turn in `traces/<id>_rep<k>.json`, where each turn has the shape `{role, content, thinking?, name?, attachments?}`. The generated chart goes here.

The developer's runner should save both files and fill in `attachments` in those two places, replacing the pasted paths.